**I assume the ip-legal portfolio report just gives a date per asset, with no explanation of where the date came from. Correct?**

No, it gives more than a date. In the output of `/ip-legal:portfolio --report`, from the ip-legal plugin in Anthropic's claude-for-legal repository, each item due within the window shows the action, the due date, the basis for the deadline and any agent or docket ID on record. A basis reads like "5th-6th anniversary of registration".

Items that are lapsed or in grace carry different details: the action, the original due date, the date grace ends, and a status of grace or lapsed. Both kinds of entry are headed by the asset ID, jurisdiction, type, and mark or title.